A museum's ticket kiosk team ships every Kubernetes manifest through Kustomize and `kubectl apply`. One developer has spent an afternoon searching for a configuration job to rerun and suspects that a teammate deleted it.

Nothing is broken. In a Claude Enterprise MCP tunnel, whether the setup component runs depends on the certificate option chosen for the install. When that option is your own server certificate, setup doesn't run at all. Installs done with `kubectl apply`, Kustomize included, require exactly that option, so setup doesn't run for them.

Before asking an Owner for a new setup token or attempting a rerun, check which certificate option the install uses. For other repair steps, a `kubectl apply` install follows the Helm instructions wherever its tool has none of its own. On a research preview tunnel, this guidance holds for release 3.0.0 or later.